The notify-templates skill of the StockPilot workshop handles explicit requests for one alert per SKU by having Claude fill the template once per SKU and write every line to the outbox file in one Bash command. Its sketch loops over rows from `batch_days_of_cover.py`:

```bash
python -c '
import json
rows = [...top-10 from batch_days_of_cover.py...]
with open("/mnt/user/sinks/outbox.jsonl", "a") as f:
    for r in rows:
        f.write(json.dumps({"channel": "ops", "sku": r["sku"],
                            "message": f":warning: Low stock — {r[\"sku\"]} ..."}) + "\n")
'
```

Calling `send_slack_alert`, or any subagent, once per SKU is prohibited, because "that's N model round-trips for template-filling."